Whole destination URLs appear in older Claude Compliance API records, while newer records hold a form such as `https://collector.example.com`. The dividing line is a change made on December 16, 2026, after which only a URL's scheme, host, and any port were recorded. Entries written before it were left with the complete URL. This applies to the Activity Feed activities `platform_telemetry_destination_created` and `platform_telemetry_destination_updated`.